New tables are the reason a self-hosted Claude Managed Agents upgrade can leave servers unable to start when migrations run under a different database role. The servers lack what they need until their own role has privileges on those tables. At each upgrade, put the name of the servers' role into the setting for your platform, which is `store.migrate_grant_to` in `compose.config.yaml` for Docker Compose and `migrate.grantTo` in the server values file for Kubernetes.